**Need a curl command to rename an RBAC group to "Engineering"**

I don't want an SDK for a one-off change. What does the raw Claude API request look like?

**Answer:** Set `RBAC_GROUP_ID` to the group's ID and `ANTHROPIC_API_KEY` to your key, then call the Update RBAC Group endpoint:

```bash
curl https://api.anthropic.com/v1/organizations/rbac_groups/$RBAC_GROUP_ID \
    -H 'Content-Type: application/json' \
    -H 'anthropic-version: 2026-10-21' \
    -H "Authorization: Bearer $ANTHROPIC_API_KEY" \
    -d '{
          "name": "Engineering"
        }'
```

The key travels as a Bearer token in the `Authorization` header, and the new name goes in the JSON body. This works for Claude Enterprise organizations only, and not on groups provisioned by an identity provider (source type `"scim"`), which the API can't modify.